An escape-room company doesn't want puzzle solutions fed into the Claude chats that staff use for drafting player hints. The filter stops an uploaded solution sheet, yet the same words get through when pasted or when a tool reads the sheet.

The filter, an AI security server for Inference hooks (a feature for Claude Enterprise organizations only), looks at one block type. Document text can arrive in an `attachment`, a `text`, or a `tool_result` block, so all three need checking. The first two use a `text` field, and `tool_result` uses `content`:

```python
def document_text(block):
    if block["type"] in ("text", "attachment"):
        return block.get("text") or ""
    if block["type"] == "tool_result":
        return block["content"]
    return ""
```

This Python helper falls back to an empty string because an attachment's `text` can be `null`.